**All Opus 4.x models with thinking off by default take the same `thinking` settings, I figured. Can I bump 4.6 to 4.7 without edits?**

That depends on the thinking type you send. Claude Opus 4.6 (`claude-opus-4-6`), like Claude Sonnet 4.6 (`claude-sonnet-4-6`), accepts two modes on the Claude API: adaptive thinking (`type: adaptive`) and legacy manual extended thinking (`type: enabled` with `budget_tokens`). Claude Opus 4.7 (`claude-opus-4-7`) and Claude Opus 4.8 (`claude-opus-4-8`) accept only the adaptive mode.

If your Opus 4.6 request uses a token budget, Opus 4.7 rejects it with a 400 error, so change it to `thinking: {"type": "adaptive"}`. All four models think only when the request sets `thinking`, so keep the parameter in.